**Reading the error from a parking kiosk**

Drivers at a parking garage ask a kiosk short questions about rates and exits. Its developer kept answers snappy on Claude Sonnet 5.5 by turning reasoning off with this setting:

```text
thinking: {"type": "between_tools"}
```

On the first test with `claude-sonnet-5-6`, the kiosk gets a 400 error whose message starts with this sentence:

```text
"thinking.type.between_tools" is not supported for this model.
```

Claude Sonnet 5.6 runs every request with adaptive thinking, so it rejects the setting that turns thinking off on Claude Sonnet 5.5. The replacement for thinking-off code is adaptive thinking at `low` effort. The developer deletes the `thinking` field or sends `thinking: {"type": "adaptive"}`, then sets effort to `low`. That last step has to be explicit, because Claude Sonnet 5.6 defaults to `medium`. The kiosk's response handling also needs an update, since replies can now start with `thinking` blocks.